**skill-creator**

skill-creator is a skill that serves as a guide for creating effective skills for Claude. Its original text is kept as `references/skill-creator-original.md` inside the skill-development skill of the plugin-dev plugin, in the GitHub repository anthropics/claude-plugins-official. The guide is meant for users who want to create a new skill, or update an existing one, that extends Claude's capabilities with specialized knowledge, workflows or tool integrations. Its frontmatter begins:

```yaml
name: skill-creator
description: Guide for creating effective skills. This skill should be used when users want to create a new skill (or update an existing skill) that extends Claude's capabilities with specialized knowledge, workflows, or tool integrations.
```